Deep listening is a practice that Anthropic's Enterprise AI Transformation Guide for Life Sciences tells leaders to prioritize, on the grounds that the most successful AI rollouts begin with listening rather than technology evangelism. Leaders ask where scientists lose time to manual assembly work, which workflows feel broken, and what keeps regulatory teams compiling submissions late into the night. According to the guide, starting with these pain points builds trust, makes sure the strategy addresses real needs, and turns scientists into advocates rather than skeptics.